A small studio is writing a Python coding helper for website projects. It carries long standing instructions, and conversations run long enough to need automatic summaries. The developer wants one request shape that handles both without re-caching the instructions after each summary.

The Claude Messages API combines threshold compaction (beta), which summarizes older context at a token trigger, with prompt caching. In the Anthropic Python SDK, pass `system` as a list of text blocks with a `cache_control` breakpoint on the last one, and enable compaction with the `compact_20260112` edit and the `compact-2026-01-12` beta:

```python
client = anthropic.Anthropic()
messages = [{"role": "user", "content": "Help me build a website"}]
response = client.beta.messages.create(
    betas=["compact-2026-01-12"],
    model="claude-opus-5-6",
    max_tokens=16000,
    system=[
        {
            "type": "text",
            "text": "You are a helpful coding assistant...",
            "cache_control": {"type": "ephemeral"},
        }
    ],
    messages=messages,
    context_management={"edits": [{"type": "compact_20260112"}]},
)
```

The system prompt is cached separately, so after a compaction only the summary needs a new cache entry.